An outbound-filtering firewall, or an egress proxy with a domain allowlist, is the control for local Model Context Protocol (MCP) servers that do need egress (outbound network access). It restricts them to their expected destinations and logs the attempts that fall outside. The stricter setup gives each server its own egress allowlist via a proxy and alerts on any other destination, because unexpected egress is often the first observable sign that something has gone wrong.